Claude's memory, the notes Claude keeps from one chat to the next, can be inspected by asking Claude directly in a chat. A prompt that does this reads:

"What do you know about me that I didn't tell you in this conversation? List everything. For each item, tell me where it comes from: your memory, my standing instructions, or somewhere else. If your memory is turned off, tell me that."

The request covers three things: a full list, an origin for each item, and whether memory is off.